**Q: New to this! I turned on Remote Login on our team's Mac and connected with a Claude Desktop SSH remote session, but it can't get at my project in Documents. Did I set up Claude Desktop wrong?**

The location of the project is the likely cause. On a macOS host that users reach through Remote Login, macOS closes three folders to SSH sessions: Desktop, Documents, and Downloads. A Claude Desktop SSH remote session works over SSH, so a project in any of them is out of its reach.

The recommended setup is to keep projects out of those three folders, so move yours elsewhere on the Mac. The folders open up only if the host's administrator gives all remote users full disk access.